The owner of a bike repair shop has approved a set of posts and wants to know where they will end up, since he pays only for a basic HubSpot plan. The social-content-engine skill in Anthropic's Small Business plugin gives Claude two ways to stage posts, meaning to schedule them without publishing, ranked by preference. The first is HubSpot social staging, available when the account has HubSpot Marketing Hub Professional or higher; the owner gets a scheduled post in the HubSpot campaign queue. The second is a scheduling CSV, used when there is no HubSpot account or the plan is not Professional; the owner gets a file to import into Buffer, Later or another tool. Because his plan is below Professional, the shop owner falls on the CSV path.